**Fixing early telemetry that lacked account metadata**

A race condition in Claude Code meant that early telemetry events could lack account metadata. The fix let SDK callers supply account info synchronously through the environment variables `CLAUDE_CODE_ACCOUNT_UUID`, `CLAUDE_CODE_USER_EMAIL` and `CLAUDE_CODE_ORGANIZATION_UUID`. It shipped in version 2.1.51, which is also the release that made macOS plist and Windows Registry available as ways to set managed settings.